**Anatomy of a `base64` image block**

A `base64` image block in the Claude Messages API has `type` set to `image` and a `source` with three fields: `type`, `media_type`, and `data`. It sits in the `content` array of a `user` message beside a text block. This Python code fetches an image with `httpx2`, encodes it, and builds that array:

```python
import base64
import httpx2

image_url = "https://platform.claude.com/docs/images/vision-example.jpg"
image_data = base64.standard_b64encode(httpx2.get(image_url).content).decode("utf-8")

content = [
    {
        "type": "image",
        "source": {"type": "base64", "media_type": "image/jpeg", "data": image_data},
    },
    {"type": "text", "text": "What is in the above image?"},
]
```